**Limiting `gh` to one repository's contents**

Letting `/usr/bin/gh` update files in the NVIDIA/OpenShell repository, and nothing wider, takes one method on one path: PUT on `/repos/NVIDIA/OpenShell/contents/**` at `api.github.com`, port 443. That pair is written as an `allow` entry inside the endpoint's `rules` list:

```json
"rules": [
  {
    "allow": {
      "method": "PUT",
      "path": "/repos/NVIDIA/OpenShell/contents/**"
    }
  }
]
```

Around it, the endpoint sets `host`, `port`, `protocol: "rest"` and `enforcement: "enforce"`. NVIDIA OpenShell's policy advisor guide (v0.1.2) presents this as its example of a complete narrow REST-inspected rule.